**Approve Spend Limit Increase Request (Claude API)**

Approve Spend Limit Increase Request is a Claude API endpoint that approves a spend limit increase request while that request is pending. It is called with the POST method:

```
POST /v1/organizations/spend_limit_increase_requests/{spend_limit_increase_request_id}/approve
```

The path parameter `spend_limit_increase_request_id` is a string holding the ID of the request to approve. Callers may also send an `anthropic-version` header, which is optional for this endpoint.